A product counsel at a software company often hears about a feature only days before it ships. She wants to see which upcoming releases need her review while there is still time.

In Anthropic's anthropics/claude-for-legal repository, the `launch-radar` Claude Managed Agent template matches the product-legal plugin and watches a product roadmap or launch tracker (Jira, Linear or Asana) for launches needing legal review. It takes a steering event, the message that directs its session, with a look-ahead in weeks:

```
Scan tracker for launches in next <N> weeks
```

The work passes through three leaf workers (subagents): tracker-reader, risk-classifier and memo-writer, and only memo-writer has `Write`. Like the other templates in that repository, it is a starting point that her platform team must adapt to the company's systems before it will work.